**Design note: why output from Claude for PowerPoint fits an existing deck and stays editable**

Two properties describe what Claude for PowerPoint adds to a presentation: the output follows the deck's existing look, and its visuals are made of native PowerPoint objects.

**Consistency with the deck**

When Claude adds a slide to an existing deck, it matches the fonts, colors, and spacing of the other slides. The content can come from the deck as well. For a new AI slide in a fintech assessment, Claude pulled growth data from the existing slides and arranged the application areas in a structured format. Conversions behave similarly: a bullet-heavy slide turned into a block layout uses the template's color scheme and fonts.

**Native objects**

"Native" here means ordinary PowerPoint elements rather than a static image. The visual layouts that Claude creates consist of PowerPoint shapes and text boxes. A presenter who wants one block of a four-block layout to be larger, a different color, in another position, or worded differently can change that element individually.

Charts share this property. Claude can produce a native PowerPoint chart from data the deck already holds or from data the user describes, and the user can then reposition its elements, adjust its colors, or restyle its labels directly in PowerPoint.

**Scope of a change**

Claude also knows which slide and object are selected. An instruction applied to one selected section of a dense slide rewrites that section and leaves the remaining sections untouched.